Completing Claude's request is the final step for a connector's authorization server in sign-up with Claude, a beta service. Claude's request is the authorization request that you saved at the start of the flow. If you saved it less than 30 minutes ago, redirect to its `redirect_uri`, passing your authorization code and Claude's `state`. Every redirect that follows the form on your permission screen uses status 302 or 303. A 307 is the wrong choice because it sends the form's contents to the client.